**Size limit for the in-memory host config snapshot on a Claude Code self-hosted runner**

*What's the limit on `--host-config-snapshot memory`, and can I land in that mode without choosing it?*

In `memory` mode the self-hosted runner holds its whole startup snapshot of the host config directory, which it uses to seed each session, on the heap with a cap of 64 MiB. If the snapshot is over the cap, sessions still start, but without host config, and they show a notice saying so.

You can land there unintentionally. The default mode is `disk`, and when the runner can't write the disk snapshot, it logs the failure and uses `memory` for that run. The flag requires Claude Code v2.1.271 or later, and self-hosted environments are in public beta on Team and Enterprise plans.